A patent-landscape service built on Claude Managed Agents lets one agent split a large job into parts. Hoping to lower spend, an engineer is about to shorten that agent's instructions and rewrite the application code that launches it.

One question comes before those edits: does the agent start dynamic workflow runs? With dynamic workflows in Managed Agents, the agent writes a workflow, that workflow starts the run's agents, and those agents spend tokens. Part of the cost is therefore determined by something the agent wrote, which the engineer's own files do not contain. The workflow should be read before either the agent or the application code is changed.

The inspection has a price. Reading the workflow is itself a paid model call, so the engineer gets that spend approved before making it, then uses what it shows to choose the edits.